**Q: How do I see my existing call lists and make a new one through Zoom's Auto Dialer API?**

Both actions use the same path, `/dialer/call-lists`, and the HTTP method decides which one happens:

```
GET  /dialer/call-lists
POST /dialer/call-lists
```

GET lists call lists, under the operation ID `ListCallLists`. POST creates a call list, under the operation ID `CreateCallList`. The two operations belong to the Call List Management tag of the Zoom Auto Dialer API, and the base URL is `https://api.zoom.us/v2`.

These endpoints are inventoried in `references/auto-dialer.md` in the Zoom plugin, a partner-built Claude plugin in the anthropics/knowledge-work-plugins repository. That file advises checking each operation's Zoom API Hub page for its exact scopes before implementation.